# A Conversation About Two Workloads on Claude Sonnet 5

A new engineer asked a colleague how their product should call Claude Sonnet 5, the legacy Sonnet model their team still runs. The product has a live chat about screenshots and a nightly catalog rewrite.

**New engineer:** Can the chat take screenshots at all?

**Colleague:** Yes. Claude Sonnet 5 reads text and images and replies in text. Through the synchronous Messages API it has a 1M-token context window and can write up to 128K tokens.

**New engineer:** What do we pay there?

**Colleague:** Input is $2 per million tokens and output is $10. The chat repeats the same long instructions, so prompt caching matters. Writing to the 5-minute cache is $2.50 per million tokens, writing to the 1-hour cache is $4, and each read is $0.20. That read figure is 10% of this model's input price. Other models use different percentages, so don't reuse it elsewhere.

**New engineer:** And the nightly job?

**Colleague:** It belongs on the Batch API, which cuts both input and output prices in half. For Claude Sonnet 5 that works out to $1 and $5 per million tokens. A night with 20 million input tokens and 4 million output tokens would cost $80 at base rates and $40 as a batch.

**New engineer:** One catalog runs past 128K tokens of output.

**Colleague:** Batches help again. Add the `output-300k-2026-03-24` beta header on the Message Batches API and Claude Sonnet 5 can produce up to 300k tokens. It's a beta feature, and the chat's synchronous calls stay at 128K.